# Design note: which switches govern SSH for Claude Science in restricted organizations

Allowing Claude Science to reach a server over SSH takes several switches in **Organization settings**, and some of them reach beyond Claude Science. This note covers HIPAA organizations and those with customer-managed encryption keys (CMEK).

**Members' computers (Claude Science page).** A CMEK Owner finds it off by default and turns it on to let members run code on their machines. A HIPAA Owner turns it on and accepts a notice. In HIPAA organizations SSH cannot work without it, not even for shell commands.

**SSH (Claude Science page).** A CMEK Owner leaves it on. For HIPAA it starts off, except where it is already on for the standalone Claude Science app, and the Owner decides whether to allow it, knowing that shell commands run with no sandbox.

**Desktop (Claude Code page).** Both kinds of organization must have it on for SSH, and its effect extends outside Claude Science.

**Computer access (Capabilities page).** In a HIPAA organization this lets members use **Add compute** and reach SSH machines from the web or a phone. It also applies outside Claude Science. It is not a way to block SSH: with it off, SSH in the desktop app is still possible.

**Role limits.** A limit on SSH by role has a gap. For HIPAA members, and for members behind a proxy that alters or strips standard browser headers, desktop app versions before 20.35637.0 stopped enforcing it when the standalone app closed. Have them update once that version is available, and turn **SSH** off organization-wide until then if needed.